**Some Claude API features have to store data to work. What limits does Anthropic put on itself for those?**

Anthropic makes three commitments for features that require storage. On scope, it retains only what is technically necessary for the feature to work. On duration, it purges retained data on the shortest practical time to live (TTL), and it aims to give customers control over how long data is kept. On use, retained data is never used for model training without your express permission. For the specifics, open the documentation page of the feature in question: it states what is held and, where a specific TTL applies, the retention duration.